A scheduled scan is one of two ways the Claude Security plugin for Claude Code checks code in GitHub Actions. It looks at the whole repository, while the other way, the pull request review, looks for flaws in the change. Because of its wider scope, the scheduled scan can also find flaws in code that merged before the action was added, or flaws that a review missed.